# How to control pull request following in Cowork project threads

These steps apply to Cowork projects in Claude Desktop when your organization deploys the app with its own model provider, has turned on the project coordinator (which gives projects threads), and has set up the GitHub connector.

## What following does

A thread watches the pull requests that it opened. A reviewer's comment, a failed check, a merge or a close makes Claude go on with the work in that thread, as long as Claude Desktop is open. Claude can push changes without asking if the thread's permission mode lets it.

## Follow only on request

1. Open **Settings**.
2. Choose **Claude Code**.
3. Turn off **Auto-fix pull requests**.
4. If you have never used the switch, it can show as off while threads still follow their pull requests. In that case, turn it on and then off again.
5. For any pull request that a thread already follows, ask Claude to stop, because it stays followed until you do.

## Organization settings that change the steps

- **Set up for HIPAA:** threads follow only once you have turned the switch on, or when you ask.
- **Code tab turned off:** the switch doesn't exist. Ask Claude in the thread to stop.

## Hold the news for a while

**Stop** doesn't end following. After you press it in a thread, news of the followed pull requests waits until you or the project's chat writes in that thread again. **Stop** in the project's chat has the same effect on each thread that began with a message of yours. After you delete a message in a thread, the news waits until you write a message there yourself.